At an engineering consultancy, a developer maintains a configuration inventory for internal tools. His entry for Claude consists of screenshots that admins send now and then, and he cannot tell whether they still show how each Claude Enterprise organization is configured. He already pulls organizations and users programmatically.

The Compliance API has an effective-settings endpoint for this gap. It returns the data-privacy, security and capability settings actually in force for one organization. It complements the directory endpoints, which cover linked organizations, users, roles and groups.

Because the endpoint reports on one organization per call, his job lists the organizations first and then requests settings for each. The call needs a Compliance Access Key (`sk-ant-api01-...`) with the `read:compliance_org_data` scope. In the settings response, `organization_id` is the bare UUID, equal to the `uuid` in the organization list.